**Kubernetes install of self-hosted Claude Managed Agents: where does our private CA cert go so it trusts an internal MCP server?**

It goes in a ConfigMap. Look for `server.trustedCA.configMapName` in your server values file. If it is already set, add the certificate authority's certificate to the `ca.pem` in the ConfigMap that it names.

If it isn't set, save the authority's certificate as `ca.pem`, set `server.trustedCA.configMapName` to `cma-trusted-ca`, and create the ConfigMap:

```bash
kubectl -n cma-server create configmap cma-trusted-ca --from-file=ca.pem
```

Finish this step before allowing the Model Context Protocol (MCP) host. With the certificate in place, add the host to `mcp.allowed_hostnames` in the settings file and apply that change.